**Rerunning every eval case at half price**

A new prompt or a different Claude model calls for testing against the complete set of eval cases, not only a quick subset. Such a run can involve many requests, and nobody needs the answers immediately. Accepting a delay, which is usually under an hour, cuts the price of both input and output tokens in half compared with standard requests. The route that offers this trade is the Batch API, where the whole suite is submitted together and its results are gathered afterward.